# Onboarding checklist: the ant CLI on a Windows laptop with an organization-scoped key

A new teammate on Windows needs to call Claude from `ant`, the command-line tool for Claude Platform, and the team uses API keys rather than the browser sign-in that `ant auth login` provides.

**1. Get a key.** API keys come from the Claude Console at https://platform.claude.com/keys/api-keys and look like `sk-ant-api03-...`.

**2. Store it where `ant` looks.** The CLI reads the environment variable `ANTHROPIC_API_KEY`. In PowerShell, save it with `setx`:

```powershell
setx ANTHROPIC_API_KEY "sk-ant-api03-..."
```

The change takes effect only in a new terminal, so open one before continuing. Teammates on bash do the equivalent by appending the export to their startup file and sourcing it, and zsh users substitute `~/.zshrc`:

```bash
echo 'export ANTHROPIC_API_KEY=sk-ant-api03-...' >> ~/.bashrc
source ~/.bashrc
```

**3. Name a workspace if the key needs one.** A personal key or service account key that is scoped to the organization requires you to say which workspace the command runs in. Either set `ANTHROPIC_WORKSPACE_ID`, which `ant` picks up automatically, or add the `--workspace-id` flag. Both take an ID of the form `wrkspc_...`.

**4. Send a first message.** This bash command passes the workspace as a flag:

```bash
ant messages create \
  --workspace-id wrkspc_01... \
  --model claude-opus-5-6 \
  --max-tokens 1024 \
  --message '{role: user, content: "Hello, Claude"}'
```

**5. Check the selection.** If the CLI picked an unexpected credential or workspace, `ant auth status` shows which credential source it chose, along with the active profile and the configuration directory paths.